Before relying on a set of fund values, an advisor wants assurance that they belong to the family she asked about and not to a namesake. Anthropic's Claude for Financial Advisors plugin sets a check on the first answer from CAISey, CAIS's assistant, in `providers/cais/ask-caisey.md`.

An opening answer about a household must name exactly one household, the one asked about, often as a link to its record in CAIS. Alternatively it may say it found none by that name, which is `NOTHING FOUND`. When the subject is an account, the answer must also name that account, in the household it names. An opening answer that names another household, or gives figures without naming one, is `IDENTITY MISMATCH`. A question that names no household, such as one about a fund's redemption terms, has no household to check, because its answer concerns the fund or topic asked about.